To keep an application serving Claude API requests after a Max, Ultra, or Team plan's included monthly credits are spent, the linked Claude Console organization needs other credits to fall back on. Requests then carry on against credits the organization has bought. The option that tops up this purchased balance is auto-reload, which adds credits only if it has been turned on.